Fourteen models through the Messages API and fifteen through Managed Agents, with no Claude Mythos version in either group: that describes one AWS option for compacting long conversations. The shared fourteen are Claude Sonnet 4.6, 5, 5.5 and 5.6, Claude Opus 4.6, 4.7, 4.8, 5, 5.5 and 5.6, Claude Fable 5, 5.1 and 5.2, and Claude Haiku 5.5. The fifteenth is Claude Haiku 4.5. These are the beta compaction lists for Claude Platform on AWS.